**The summary shows up late: is the stream stuck?**

A developer streams a hard question through the Claude Messages API with `display: "summarized"` and sees no summary text while Claude thinks. For two models this is expected: a block's summary, when there is one, arrives only once its thinking is finished. Until then, the client should let each `thinking_delta` event with an empty `thinking` string count as progress, so that its timeout does not fire. The models with this behavior are Claude Opus 5.6 (`claude-opus-5-6`) and Claude Sonnet 5.6 (`claude-sonnet-5-6`).